**I'm wiring Safety Cases into our ticketing system. Can Anthropic push an event to my endpoint when one is created?**

No, Anthropic doesn't send webhooks for Safety Cases in Enterprise Frontier Safeguards (beta), and it doesn't notify you automatically when it creates one. Detection has to run from your side, in one of two ways.

You can monitor your Case bucket, the bucket in your own cloud account where Anthropic writes Safety Case files, and raise a ticket or SIEM alert based on storage updates. You can also poll the Safety Cases API, which is in beta and available on select platforms. Either approach helps you respond quickly.